The `tres-erp-rule-suggestions` skill in the TRES Finance plugin for Claude Code marks one inventory instruction as critical: "Each inventory rule should target exactly ONE asset class by default." An inventory rule is an ERP rule that sets `inventory_account`, and the skill warns that multiple asset classes in a single one will break reconciliation. Asset classes are combined only if the client explicitly requests it with a clear reason. Low-volume related assets that don't warrant their own rule are left to fall through to the default catch-all.